An IT administrator at an architecture firm has moved staff to a third-party deployment of Claude Desktop. Several architects report that add-ons they installed earlier no longer load.

The setting to check is `isDesktopExtensionEnabled`, shown in the app as "Allow desktop extensions". It is a boolean in the managed configuration of Claude Desktop on 3P (third-party deployments), available since version 1.2581.0, with a default of `false`. It lets Claude Desktop load desktop extensions, which are `.dxt` and `.mcpb` files. Left unset, it is off in a third-party deployment and on otherwise, which accounts for the architects' reports.

Setting `isDesktopExtensionEnabled` to `true` loads the extensions that are already installed. It goes no further than that: in a third-party deployment, users cannot install new extensions even with the key turned on.